**What URL do I hit to see my Managed Agents sessions on Bedrock?**

Send a GET request to the List Sessions endpoint for Managed Agents on Amazon Bedrock, which belongs to the beta API:

```
GET https://bedrock.$AWS_REGION.amazonaws.com/anthropic/v1/sessions
```

`$AWS_REGION` is a placeholder for your AWS region, and it sits in the hostname between `bedrock.` and `.amazonaws.com`. The path after the host is `/anthropic/v1/sessions`. Every query parameter is optional. With none, the endpoint returns sessions newest first, excludes archived sessions, and gives up to 100 results per page. Filters such as `agent_id`, `memory_store_id` or `include_archived` go in the query string when you need to narrow or widen the list.